**Test plan: verifying web limits for a Claude Managed Agents agent on `limited` networking (Python SDK)**

*Fixture.* A cloud environment uses `limited` networking, so its `allowed_hosts` list also governs `web_search` and `web_fetch`. That list is `["docs.example.com", "arxiv.org"]`. The agent under test is created like this:

```python
agent = client.beta.agents.create(
    name="Research Agent",
    model="claude-opus-5-6",
    tools=[{
        "type": "agent_toolset_20260401",
        "configs": [
            {"name": "web_search", "allowed_domains": ["docs.example.com", "arxiv.org"]},
            {"name": "web_fetch", "blocked_domains": ["ads.example.com"]},
        ],
    }],
)
```

*Case 1: configuration.* Print the toolset's entries and compare them, by `name`, with what was sent.

```python
for tool in agent.tools:
    if tool.type == "agent_toolset_20260401":
        print(json.dumps([config.to_dict() for config in tool.configs], indent=2))
```

*Case 2: passing the host check.* Create a session. Both search domains are within `allowed_hosts`, so the 400 error for unmatched entries should not occur.

*Case 3: failing the host check.* Repeat with an environment whose list is `["example.com", "arxiv.org"]`. Expect a 400 at session creation, since `example.com` there matches that exact host only. Changing it to `*.example.com` clears the error, and so does dropping `docs.example.com` from `allowed_domains`.

*Case 4: update path.* Send a session update that adds a search domain absent from `allowed_hosts`. Expect a 400 here as well.

*Case 5: fetch outside the host list.* Have the agent fetch a URL on `blog.example.com`. The agent's denylist does not block it, but `allowed_hosts` does not match it, so expect the error result `url_not_allowed`.

*Case 6: search on a subdomain.* The tool entry `docs.example.com` covers its subdomains, while the same string in `allowed_hosts` does not. A search result from `v2.docs.example.com` should be omitted from the results.